A tool schema enforces the shape of output in Claude tool use, which makes tools useful for structured, guaranteed-shape results. The developer defines the fields, and Claude's call arrives in the Claude API response as a `tool_use` block with a JSON object of arguments. This suits cases where a JSON object with specific fields is required and prose that happens to contain the information is not enough.